A researcher set her virtual desktop to 2560×1440 to fit more windows, and the example program now refuses to connect. The cause is a limit in the example driver of the Computer Toolset Quickstart, in Anthropic's anthropics/claude-quickstarts repository.

That driver does no scaling. It sends the screen as it is, and when it connects it refuses any screen wider than 1920 or taller than 1200. According to the README, a larger screen may need scaling to fit the model's image limits, and the coordinates would then have to be scaled back. The driver also doesn't handle a screen that changes size while it is connected.

Her quickest fix is to start the VNC server at a supported size and leave it there:

```bash
Xvnc :1 -geometry 1280x800 -depth 24 -SecurityTypes None -localhost -rfbport 5900 &
```